A tester at a utility company finds that a meeting option in the field crew's app works on her iPhone but not on a colleague's Android phone, even though both builds come from one React Native codebase. The partner-built Zoom plugin in Anthropic's knowledge-work-plugins repository anticipates this in the support/field workforce scenario of its React Native Meeting SDK reference. It warns that "Android/iOS parity is not guaranteed."

The scenario handles the gap in two ways. Per-platform settings are tuned independently, so the team configures Android and iOS separately instead of assuming one set of values fits both. Runtime fallback handling is also added for unsupported feature flags, so the app has a fallback when a flag isn't supported.